`vault_ids=[vault.id]` is the argument that gives a new Claude Managed Agents session (beta, header `managed-agents-2026-04-01`) access to an end user's stored credentials. A vault is the collection of credentials associated with one end user, and its ID is passed in a list when the session is created. In Python:

```python
session = client.beta.sessions.create(
    agent=agent.id,
    environment_id=environment.id,
    vault_ids=[vault.id],
    title="Alice's Slack digest",
)
```